`fetchOptions.client` is the Deno-specific proxy setting of the Anthropic TypeScript SDK. It receives an HTTP client made by `Deno.createHttpClient`, whose `proxy` object holds the proxy's `url`. In Deno code, the SDK is imported from `npm:@anthropic-ai/sdk`. Node.js and Bun use other `fetchOptions` keys, `dispatcher` and `proxy` respectively.

```typescript
import Anthropic from "npm:@anthropic-ai/sdk";

const httpClient = Deno.createHttpClient({ proxy: { url: "http://localhost:8888" } });
const client = new Anthropic({
  fetchOptions: {
    client: httpClient
  }
});
```